**Self-test: async tools on the Claude Messages API**

An async tool call is one that the application first answers with a running result (a `tool_result` with `status: "running"`) and completes later with a final result. Decide whether each statement is true before reading the answer.

**1. No Haiku model supports async tools.**
False. `claude-haiku-5-5` does. The other supported models are `claude-opus-4-8`, `claude-opus-5`, `claude-opus-5-5`, `claude-opus-5-6`, `claude-sonnet-5`, `claude-sonnet-5-5`, `claude-sonnet-5-6`, `claude-fable-5`, `claude-fable-5-1`, `claude-fable-5-2`, `claude-mythos-5`, `claude-mythos-5-1` and `claude-mythos-5-2`.

**2. A slow tool reached through the MCP connector can be given a running result.**
False. Calls to MCP connector tools can't be async, and the same holds for server tools.

**3. When Claude calls the wait tool, the application can reply with `status: "running"`.**
False. The wait tool (`wait_20261101`) lets Claude pause until a result arrives, and a call to it can't itself be async.

**4. A call made by Claude's code through programmatic tool calling is excluded from async handling.**
True.

**5. A custom tool search that returns `tool_reference` blocks can send a running result first.**
False. Such a call can't be async. After the search finishes, the application sends one final result made up of those blocks and nothing else.

**6. While a `check_invoice` call is running, `claude-opus-5-6` is certain to hold off on a `send_payment` tool.**
False. The model keeps working during a running call and can invoke a risky tool, such as a payment or a deploy, before an approval or a check has passed. The application's own code has to enforce that requirement without relying on the model's reading of a tool result.